Storing intermediate results in tables can go two ways for an agent in a `cloud` environment of Claude Managed Agents (beta). One route is through a language binding, such as the `sqlite3` module in Python, which reaches SQLite. The other is PostgreSQL 16, whose server is installed along with `psql` but is not started by default. The same caveat holds for Redis 7: its server sits installed and idle by default, next to `redis-cli`.